**Q: Am I right that the Code Review Plugin drops any finding scored under 80?**

Yes. Anthropic's Code Review Plugin gives every issue found by its `/code-review` agents a confidence score from 0 to 100, and it reports only the issues at 80 or higher. Anything below the 80 threshold is filtered out to reduce false positives. That includes an issue scored 75, which the plugin's scale describes as highly confident, real and important. The threshold applies whether the review goes to the terminal or, with the `--comment` flag, to the pull request as a comment.